Nhung Ho, Intuit's Vice President of AI, looked ahead at the close of Anthropic's Intuit case study, which covers Claude-powered tax explanations in TurboTax. Ho's words were: "We are incredibly excited about Anthropic's current Claude models and future developments, as each advancement has the potential to unlock more capabilities."